**Q: What fields go in legal-builder-hub's `allowlist.yaml`?**

There are five, following the schema in `skill-installer/references/allowlist.md` of the `legal-builder-hub` plugin (anthropics/claude-for-legal):

- `mode:` is `restrictive` or `permissive`.
- `registries:` holds what the user provided plus the default.
- `publishers:` lists GitHub owners or orgs that the user named or that own the trusted registries.
- `connectors:` holds approved MCP server URLs, if the user provided a list.
- `licenses:` is seeded from the user's deployment context.

The plugin's `cold-start-interview` skill writes this file during setup, and the skill installer reads it before fetching anything. The interview also summarizes the policy in the profile's `## Sources I trust` section so that a human can see it.